**Minimum Go SDK version for calling the Claude Files API with no beta header?**

Version 1.65.0. The Files API is out of beta, and from Claude API Go SDK 1.65.0 onward you call it through `client.Files` without sending any beta header. A project on an earlier release should upgrade before switching to that form.

Once upgraded, an upload is a plain method call:

```go
meta, err := client.Files.Upload(ctx, anthropic.FileUploadParams{
    File: anthropic.File(f, "upload_me.txt", "text/plain"),
})
```

The variable `f` is an `io.Reader`, such as a file opened with `os.Open`. Older code may still send `files-api-2025-04-14`, which was the Files API's beta header, and that code can be moved over to `client.Files`.